**`top_k`, `top_p`, `temperature`: the two-condition rule**

`temperature`, along with `top_p` and `top_k`, is rejected under a narrower rule when a request uses a Claude API version that predates `2026-10-21`. Two conditions must hold together for the 400 error:

- The parameter is set to something other than its default.
- The target is a Claude 4.7 or later model, or Claude Mythos Preview.

Version `2026-10-21` drops both qualifiers. It removed the three request parameters, so including them there returns the 400 error without regard to value or model.